"How do you measure success? Revenue? Profit? Customer lifetime value? Repeat purchases?" Asking an owner this before ranking products avoids a revenue-only list, which can favor items that shine once and bring no repeat customers. Sales performance could equally be read through margin, velocity, lifetime value or retention. After the owner answers, the ranking follows their metric, or blends several for balance. Anthropic's Small Business plugin gives Claude this approach in its content-strategy skill, under the gotcha called "Missing the composite picture."